**Q: Can I filter on `tool.read_write` = `write` to find every script that changed a file in Claude for Excel?**

Not reliably. On the Claude for M365 add-in's `agent.tool_execution` span, sent to your custom OpenTelemetry collector, `tool.read_write` is `read` or `write`. For six tools, however, the value follows the permission mode and not what the tool does. It is `write` in "Ask before edits" and "Accept all edits" mode, and `read` in "Skip all permissions" mode.

Those are the `deferred` tools, which the add-in does not hold for approval before they start: `execute_office_js` (runs a script Claude wrote), `store_blob`, and Outlook's `present_draft_email`, `present_draft_event`, `set_appointment_recurrence`, and `update_writing_style`. To see every script, including those that changed the document, filter on `tool_name` `execute_office_js`.